**A hidden option still showing in one menu**

An administrator's organization has a policy that hides the environments Anthropic manages. A project lead then sends her a screenshot from an older app build: when he chooses an environment for his project, those options are still listed. She wonders whether the policy is misconfigured.

The app version is the thing to check. In Claude Desktop v1.21459.0 (2026-07-14), the projects environment picker, the control for choosing a project's environment, was changed in third-party (3P) deployments to respect an organization policy that hides Anthropic-managed environments. The change concerns organizations that have such a policy. She asks the project lead to update Claude Desktop. With that release installed, the picker follows the organization's policy and hides the Anthropic-managed environments.